To keep servers identical, a fitness club chain's developer runs every maintenance command on all of them in a loop. The next job is rerunning the initialization step for the membership assistant's connection, which spans an original machine and one added later.

This command must stay out of the loop. For a Claude Enterprise MCP tunnel on Docker Compose, setup runs only on the first host. On an added host it can add a second certificate authority (CA) to the tunnel and replace that host's certificate.

The setup component writes its CA and the proxy's server certificate to `data/`, and it keeps a CA that it finds there. The developer leaves `data/` in place and runs setup from the first host's deployment directory alone. For research preview tunnels, these instructions start at release 3.0.0.